Working in public, as Anthropic describes its own practice in "Building effective human-agent teams," has four parts. The company chooses a handful of security boundaries and creates matching workspaces and document sharing settings. New channels default to public within the organization, and decisions land in channels, docs and meeting notes every time. Artifacts and notes are written so agents can find them, since agents are now a primary consumer of team documentation. AI is given the right tools and information for its job. Anthropic notes that defaulting information to internally public can require cultural shifts.